**Legal hold: from custodian names to their chats**

*I have named custodians for a legal hold in our Claude Enterprise org. What does the Compliance API need from me?*

It needs user IDs, which come from List organization users. Pass 1–10 of them as `user_ids[]` for an export ordered by `created_at`:

```bash
curl --fail-with-body -sS -G \
  "https://api.anthropic.com/v1/compliance/apps/chats" \
  -H "x-api-key: $ANTHROPIC_COMPLIANCE_ACCESS_KEY" \
  -H "anthropic-version: 2026-10-21" \
  --data-urlencode "user_ids[]=user_01WxYzAbCdEfGhJkMnPqRsTu" \
  --data-urlencode "created_at.gte=2025-06-01T00:00:00Z" \
  --data-urlencode "limit=100"
```

Following those custodians by update time takes a different query. Run the organization-wide `order_by=updated_at` walk without `user_ids[]` and select their chats from the results. Adding `order_by=updated_at` to the user filter returns 400, and pairing it with an `updated_at.*` bound is deprecated and rejected after September 22, 2026.